**Reference card: two cache-friendly request shapes for the Claude API**

A `cache_control` breakpoint marks the end of a prompt prefix that later requests can reuse if its bytes match exactly.

**Shape A: independent requests with a common preamble.** Use it when calls share few-shot examples, retrieved documents or instructions and only the final question changes. The breakpoint closes the shared part, and the question has no marker.

```json
"messages": [{"role": "user", "content": [
  {"type": "text", "text": "<shared context>", "cache_control": {"type": "ephemeral"}},
  {"type": "text", "text": "<varying question>"}
]}]
```

**Shape B: an ongoing conversation that receives a new operator instruction.** Resend the cached system block with every byte the same, and add the instruction as the final entry with `role: "system"`.

```json
"system": [{"type": "text", "text": "<stable core>", "cache_control": {"type": "ephemeral"}}],
"messages": [
  ...history,
  {"role": "user", "content": "..."},
  {"role": "system", "content": "Terse mode enabled - keep responses under 40 words."}
]
```

Text is the only content type that this appended message can hold.

**Where Shape B works.** No beta header is needed, but both the model and the platform must support system messages inside `messages[]`. The supporting models are Claude Haiku 5.5, Claude Sonnet 5.5, Claude Sonnet 5.6, Claude Opus 4.8, Claude Opus 5, Claude Opus 5.5, Claude Opus 5.6, Claude Fable 5, Claude Fable 5.1, Claude Fable 5.2, Claude Mythos 5, Claude Mythos 5.1 and Claude Mythos 5.2. Claude Sonnet 5 is absent from that list and uses top-level `system` instead.

In both shapes the stable text physically precedes the text that changes, which is what a prefix match requires.